The content-strategy skill in Anthropic's Small Business plugin, published in the GitHub repository anthropics/knowledge-work-plugins, includes a reference file titled "More sources" (`small-business/skills/content-strategy/reference/v2_sources.md`). That file adds two places the skill can draw data from when it writes a sales brief: Shopify, for product-level detail, and Stripe, for subscription and recurring revenue. The brief is the skill's strategic output on what a business should promote. The file describes the addition as "More signal behind the brief" and states that the brief is unchanged in shape.